**The `description` and `when_to_use` fields and angle brackets (Claude Code skills)**

`description` and `when_to_use` are text fields in the YAML frontmatter of a Claude Code skill's `SKILL.md` file. Claude Code displays any `<` in these two fields as `&lt;` and any `>` as `&gt;`. A placeholder wrapped in angle brackets therefore looks different on screen from what the author typed.

```yaml
---
description: Deploy <branch> to staging
---
```

With this frontmatter, the description appears as `Deploy &lt;branch&gt; to staging`. Square brackets or the `argument-hint` field avoid the problem.